**Claude Sonnet 5.5: maximum prompt length**

Claude Sonnet 5.5 (`claude-sonnet-5-5`) accepts prompts of at most 1,000,000 tokens. The figure appears in an error that the Messages API returned in the Claude Cookbook's extended thinking notebook, where an oversized request used `thinking={"type": "adaptive"}` and `max_tokens=20000`. Thinking tokens, which the model spends reasoning before its answer, count toward `max_tokens` and the context window as well.

```
prompt is too long: 1800065 tokens > 1000000 maximum
```